A new hire at a podcast-hosting company is asked which Claude API calls could run later at a discount. She opens a usage profile that totals spend per model and cannot tell live listener features from background transcript summaries.

The discount comes from batch processing, whose savings ceiling is 50% of spend on standard-tier traffic that no one is waiting on. A profile grouped by model cannot show that split, so she segments the traffic first, in three ways:

- Grouping by `service_tier` shows what already batches, which is outside the standard-tier spend being sized.
- A finer `time_bucket_width` exposes scheduled spikes, such as a burst at the same hour every night.
- Asking the application's owner settles which traffic can wait.

With those answers she knows which spend to halve for the estimate.